`CLAUDE_CODE_SUBPROCESS_ENV_SCRUB`, when set to `1`, makes Claude Code strip credentials from the environments of the subprocesses it starts, such as Bash commands, hooks, and stdio MCP servers. A credential is recognized by its variable name or by its value. GitHub tokens and proxy settings are left in place. `claude-code-action` sets the variable automatically when `allowed_non_write_users` is configured.

```bash
export CLAUDE_CODE_SUBPROCESS_ENV_SCRUB=1
claude
```